**Q: The marketing-monday skill draws on growth numbers, customer reviews and competitor research. Do I end up with three reports to read?**

You get one. The deliverable of marketing-monday, the weekly growth briefing skill in Anthropic's Small Business plugin, is a single merged brief with three actions at the end. Its inputs come from the `growth-pulse` skill, the `review-reputation` skill and a web competitor scan, but Claude is told not to staple three reports together. The skill sets its own failure test: if the output reads as a growth section, then a review section, then a competitor section with no connective sentence between them, it has failed. One connection the skill gives as an example is a falling win rate with strong lead volume alongside review complaints about response time.